**Q: With one afternoon to make a Claude API prompt cheaper, should I tighten the wording or look at something else first?**

Audit for instructions that trigger redundant actions, and trim words only afterward. Read the prompt looking for anything that could cause duplicate lookups, re-deliberation or unneeded tool calls. The measurements support that order: "verify twice" added 48% per-case cost and "be maximally thorough" added 39%, and in one decomposition a single extra tool round added roughly a third of the per-case cost. Longer text that triggered nothing was nearly free when cached, so tightening it offers little. Confirm that caching is healthy first, and re-measure any change on your own eval.